**Did MCP add skills as a brand-new primitive, next to tools and resources? I saw a proposal along those lines.**

You probably saw SEP-2076, which treats Agent Skills as a first-class primitive in the Model Context Protocol (MCP). SEP-2640, the Skills Extension created on 2026-04-23 and now Final, cites SEP-2076 in its references as the alternative approach.

SEP-2640 itself uses the existing Resources primitive. A skill is a directory of files, minimally a `SKILL.md`, and each file is exposed as an MCP resource, conventionally under the `skill://` URI scheme. The extension defines three methods: `skills/list` and `skills/get`, which every server declaring the extension implements, and the optional `resources/directory/read`. Everything else relies on existing protocol surface.